**Cross-session messaging versus subagents and agent teams**

Cross-session messaging in Claude Code passes messages between separate sessions, whether on the same machine, on another machine or in the cloud. Subagents and agent teams cover a different scope: messaging within a single session or within a team. The same `SendMessage` tool serves both kinds, so a permission deny rule on `SendMessage` also removes messaging to subagents and agent-team teammates. Structured agent team protocol messages stay within a team, and only plain text crosses between sessions.